People following an incident need answers to four questions from each update: what is happening, who is affected, what is being done about it, and when they will hear more. Covering those four points, stating them clearly and factually, and sending updates on a regular cadence is the communication guidance given by the incident-response skill in the Engineering plugin from Anthropic's knowledge-work-plugins repository.